Crossword constructors using a clue-writing assistant asked for three things: to tell the agent what theme they want, to halt it when it heads down the wrong path, and to have it keep reworking clues against the house style rules. The developer wondered whether each request needed its own endpoint.

Claude Managed Agents handles all three as events sent to one place, `POST /v1/sessions/{id}/events`. The event type decides what happens:

- `user.message` delivers a user message, such as "build the theme around rivers."
- `user.interrupt` interrupts the agent while it is running, which suits the halt control.
- `user.define_outcome` starts an iterate loop graded against a rubric, meaning a set of criteria for judging the work. Here the house style rules serve as the rubric.

The crossword app needs one sending function and three event types, chosen by which control the constructor uses.